**I'm new to Novus from Pendo. What do I have to set up, and what do I get back?**

Setup has two parts, as Pendo's Chief AI Officer Zain Lakhani described it. You link your codebase on GitHub, and you install a Novus snippet that detects clicks and records session replays. From then on Novus surfaces insights continuously. Lakhani's example message was: "We noticed a drop in this funnel from checkout to order confirmation. There are a bunch of flags. Here's a PR." That PR, a pull request with the proposed code change, is generated by Claude Managed Agents, the Anthropic product for cloud-hosted agents that Novus runs on.